**The life of an App Attest token**

An App Attest access token is the credential that lets one installation of an iOS or macOS app call the Claude API. Its life has four stages.

*Issue.* No token exists until the app first uses Claude on a device. At that point the app asks Anthropic for a challenge, attests the device with Apple's `DCAppAttestService`, and trades the verified attestation for an access token. The attestation is the evidence, produced through Apple's App Attest service, that this installation is a genuine and unmodified build of the app registered in the Claude Console.

*Use.* The token is scoped to the developer's workspace, and whatever the device consumes is billed there. It permits two operations: sending messages and counting tokens.

*Expiry and renewal.* A token lasts 1 hour. The Claude for Foundation Models Swift package, through which apps use App Attest, carries out the initial exchange and obtains replacements as tokens run out, so the developer writes no attestation code. The package is in beta, needs the OS 27 betas, and may change its APIs while the beta lasts.

*Revocation.* The app's registration in the Claude Console is called an app integration. Revoking it is the way to stop an app that has been compromised or retired. Tokens still outstanding are revoked, and devices can no longer request new ones, so the renewal cycle ends. The action applies to every bundle ID in the integration and cannot be undone. Access returns only when the developer creates a new app integration and updates the app to use the new integration's client ID.